People who lack a technical background could use AI to build companies of their own, and that prospect excites one Zapier product leader. In his words, "AI makes it much easier to turn ideas into reality." The speaker is Reid Robinson, Zapier's Lead Product Manager of AI, whose view of AI as a powerful aid to anyone starting a business appears in Anthropic's case study on Zapier.